**Q: There are two variables for the MCP Inspector's encryption key, one ending in `_FILE`. Does it matter which I pick?**

It matters, because the choice decides who can read the key that encrypts the secrets file in MCP Inspector v2.

`MCP_INSPECTOR_SECRET_KEY` puts the key in the Inspector's environment. The same user or root can read it from `/proc/<pid>/environ`, and for a container it shows through `docker inspect` or `docker exec`. It also sits wherever you saved it for launching, such as a shell profile, an `.env` file or a Compose file.

`MCP_INSPECTOR_SECRET_KEY_FILE` limits exposure to those who can read the key file. The Inspector must read that file itself, so its own user still has access.